To find out when a Westlaw Deep Research report is finished, Claude is instructed to check the status repeatedly and to continue until `is_terminal` in the response is true. Each pair of checks must be separated by a Bash `sleep`, and two checks in a row with no pause are never allowed. The rule comes from the `cocounsel-legal:deep-research` skill of the CoCounsel Legal plugin, and the tool being polled takes the identifier that the start call returned:

```
legal_research_check_deep_research_status(conversation_id)
```